The audience rule and the echo rule are two of the three rules governing commercial rates in the Claude for Manufacturing config profile. Audience permits using and displaying rates in internal artifacts: cost-basis sheets, internal margin lines and priced downtime. It bars them from any customer-facing artifact, the readable setup summary, the config profile page, the gaps list, sample data and logs. Echo shows a rate back once, in the onboarding step 10 approval draft, so the plant can catch a typo; afterwards the rate is confirmed by name, not value.